Fatima is a Slack Org Admin at a manufacturer whose Slack runs on Enterprise Grid, with separate workspaces for each plant. She sends `@Claude connect` to link Slack with the company's Claude organization and gets two codes back where she expected one.

This is how pairing works on Enterprise Grid for Claude Tag, the Team and Enterprise feature that has Claude working in Slack channels. When a Slack Org Owner or Org Admin sends the command, the reply carries both kinds of code. The one beginning `workspace_` pairs only the workspace where the command was sent. The one beginning `enterprise_` pairs the whole Grid.

The `enterprise_` code is the one to use. A Claude Owner pastes it into the **Paste the pairing code** field at `claude.ai/admin-settings/claude-tag` and clicks **Pair workspace**. Pairing codes expire 15 minutes after they're issued, so Fatima should hand it over immediately.